**Q: Someone told me Claude Enterprise lets admins just ask about costs in plain English instead of digging through reports. True?**

That's right. The feature is called Analytics Chat, and it gives Claude Enterprise admins natural language answers about cost. Anthropic's webinar "Controlling Cost and Maximizing Value: Guidance for Enterprise Admins" includes it in the lightweight setup that Anthropic says a single admin can turn on the same day. The webinar also groups Analytics Chat with its tracking and reporting tools, next to the analytics dashboard, the spend report CSV export and the Analytics API for usage and cost data.